Some calls from Olu's invoice-processing service to Claude take much longer than usual but still succeed. He suspects that they are being sent more than once, and he has started counting outgoing requests at his proxy to prove it.

The Anthropic SDK reports that number on its OpenTelemetry spans. On an SDK span for a request, such as `anthropic.messages.create`, the integer attribute `http.request.resend_count` is the number of times that the SDK resent the request. It counts resends for any reason, a retry being one example.

When the SDK didn't resend the request, the attribute is absent, so a query for the value `0` won't find those spans. Olu filters for spans where `http.request.resend_count` exists and compares their durations with the spans that lack it. A value of `2` means that the SDK resent the request twice.